An immunologist has a set of test tasks for AI models but is stuck on the next question: if a later model passed the hard ones, what would he actually do differently?

In AI Fluency for Scientists (beta), a Claude Academy course, lesson 39 has Claude draft the options. He goes to his course chat, the conversation with Claude used for the course exercises, and sends this prompt:

```
Run my benchmark, and look at the items you fail. If a future model passed them reliably, what could I do differently in my work? Give me three rules in this form: when this item passes this reliably, I will make this change and keep this check.
```

The three rules are candidates. He then picks the one that matters most and pushes back on it, keeping any check that protects patients or that a regulator requires.